Suppose a user asks Claude to run a test suite that takes 20 minutes and also to write release notes unrelated to those tests. Claude can draft the notes while the suite runs, because the application has reported that the tests are not done yet. The results are delivered by the application when the run ends, at which point Claude can investigate whatever failed. Anthropic uses this scenario to explain async tools, available on Claude Opus 4.8 and newer models as of December 9, 2026.